**Q: Beyond ordinary web apps, what would a Playground plugin code map include for agents, data pipelines or plugin-based software?**

All three appear as example topics in the code-map template of Anthropic's Playground plugin (repository anthropics/claude-plugins-official), which describes interactive architecture diagrams with click-to-comment feedback. An agent system map shows prompts, tools, skills and subagents. A data pipeline map shows sources, transforms, sinks and scheduling. A plugin/extension architecture map shows core, plugins, hooks and events. Someone diagramming an agent, for instance, would put its prompts, tools, skills and subagents on the canvas, click a component to leave a comment, and copy the generated prompt containing those comments back into Claude.